The two-request test checks, with no usage report, whether the Claude API reads an end customer's user profile ID on a given code path. Send the same request once with a malformed ID such as `not-a-profile` and once with a real `uprof_` ID.

| Malformed ID | Real ID | Meaning |
| --- | --- | --- |
| `400` | Success | The API reads the ID on that path |
| Success | Any result | It doesn't |

Your Anthropic account team can also confirm what share of end-customer requests carry an ID.